**Warning: `message_delta` usage is cumulative**

The `usage` field of a `message_delta` event, which appears near the end of a streamed Claude Messages API response, holds cumulative token counts. Each figure is a running total and should not be read as the number of tokens added by that one event.

```sse
event: message_delta
data: {"type": "message_delta", "delta": {"stop_reason": "end_turn", "stop_sequence":null}, "usage": {"output_tokens": 15}}
```

In this event, 15 is the total of output tokens so far. A stream can contain more than one `message_delta`, so summing their counts would overstate usage.